**`starting_date` and range-rollup mode**

`starting_date` is a query parameter of the Claude API's beta Get Plugin Usage endpoint, `GET /v1/organizations/analytics/plugins`. It gives the inclusive first day of a range as a UTC date in YYYY-MM-DD format, with 2026-01-01 as the earliest allowed value. Setting it switches on range-rollup mode, as on the `/skills` endpoint: each entity gets one row aggregated over the whole range. It replaces the single-day `date` parameter, so send one or the other, never both.

```
GET /v1/organizations/analytics/plugins?starting_date=2026-01-01
```